Claude Code's own background work appears as one collapsed "System tasks" row, and pressing Enter on the row shows the tasks it contains. This grouping came with Claude Code 2.1.285 on September 29, 2026, and covers the work Claude Code starts for itself. The list where the row appears is the one opened by `/tasks`.